**Q: Someone told me Zoom RTMS gives you more than audio, and that it works outside ordinary meetings too. True?**

True on both counts. RTMS, short for Realtime Media Streams, provides real-time access to five kinds of live data: audio, video, transcript, chat and screen share. The `zoom-rtms` skill in the partner-built Zoom plugin says that this data can come from Zoom meetings, webinars and Video SDK sessions. The app type depends on which of those you target. Meetings and webinars use a General App, while Video SDK sessions use a Video SDK App.